**Q: I heard the Zoom Meeting SDK on web only works as a full-page takeover, with no way to put the meeting in one part of my layout. True?**

That is mistaken. The Zoom Meeting SDK for web has two UI options, as the partner-built Zoom plugin's `build-zoom-meeting-sdk-app` skill lays them out. Client View is the full-page Zoom UI experience, which is the one you heard about. Component View is an extractable, customizable UI that lets you embed the meeting in a div. The two are distributed differently: the CDN script provides `ZoomMtg` for Client View, while the npm package `@zoom/meetingsdk` provides `ZoomMtgEmbedded` for Component View.